While pasting a deploy command, a developer at a flower-delivery service swapped a value, and now the bucket test says "Anthropic could not assume the verify role". In customer-owned storage for Enterprise Frontier Safeguards (EFS, in beta), the **Connect storage** command must run exactly as shown so that the external ID and role names are right.

If the organization ID was changed, run the dialog's command again. Should Terraform stop over the changed ID, its message says what to add to the command.

CloudFormation has a separate path for a changed `RoleDigest`, or for a changed organization ID when the stack's name differs from the dialog's. Before acting, open the stack whose deploy succeeded in the AWS CloudFormation console and check **Created time** on **Stack info** and `BucketName` on **Outputs**; those two values decide the next step.